**Bucket is activated, ID is right, payload matches a working example, and the attach still fails. What else could block it?**

An arrangement at the organization level can. Check `error.details.error_code` on the Admin API response, because two Enterprise Frontier Safeguards (EFS, in beta) attach errors aren't about your Cloud Storage bucket.

`baa_confirmation_required` means your organization has a Business Associate Agreement (BAA). Turn on EFS in the Claude Console and select the checkbox about protected health information.

`workspace_policy_violation` means your organization's policy refuses the request. One example is a policy that requires Anthropic Human Review, which is always off with EFS. Change the policy first.

With either code, the failed request changed nothing unless its `message` lists changes that were saved.